Charging every input token at the uncached rate gives the no-caching price of requests that have already run. Anthropic applied that re-pricing to research runs of Claude Sonnet 5.5, Claude Opus 5.5, and Claude Fable 5.1 in which the evaluation harness had set the cache breakpoints. The runs date from October 22, 2026, and match the effort levels of the November 3 measurement, though they are separate runs. The result is the DeepResearch Bench II caching chart in Anthropic's cost-and-intelligence guide, and the effort chart draws on the same October runs.